The customize component of the Privacy Legal plugin, listed on the Claude marketplace, provides guided customization of the user's privacy practice profile. It lets a user change one thing without re-running the whole cold-start interview, which is the plugin's first-run interview that learns the user's privacy practice. Items that customize can adjust include risk posture, escalation contacts and the Data Processing Agreement (DPA) playbook.